A contractor maintaining a video kiosk for a museum finds that his app joins the call, but his attempt to receive another participant's video keeps failing. He wants to know where in the code that request belongs.

The Zoom plugin's `video-sdk/windows` skill addresses this in its troubleshooting links for the Zoom Video SDK for Windows. When a video subscription fails, it advises subscribing inside the `onUserVideoStatusChanged` callback. Subscribing is the step that asks for a user's video, and a callback is a method the SDK calls on the application's delegate, the event listener registered with `addListener`. So the contractor should move his subscribe call into his delegate's `onUserVideoStatusChanged` method. The skill points to its Video Rendering guide, `examples/video-rendering.md`, for this problem, and to its Common Issues guide for quick diagnostics.